`tool_use_id` links the application's reply to a Claude API memory tool call (Claude 4 and later models). The reply is a `tool_result` block, and this field repeats the `id` from Claude's `tool_use` block. In the following answer to a `view` of `/memories`, `content` is a text string that holds the directory listing; for a file, the string holds the file contents.

```json
{
  "type": "tool_result",
  "tool_use_id": "toolu_01C4D5E6F7G8H9I0J1K2L3M4",
  "content": "Here're the files and directories up to 2 levels deep in /memories, excluding hidden items and node_modules:\n4.0K\t/memories\n1.5K\t/memories/customer_service_guidelines.xml\n2.0K\t/memories/refund_policies.xml"
}
```